Kwame has upgraded his chart on GKE and assumes the existing sandboxes came along. Objects created earlier may still be stored in the old format.

Step 2 of the `v1beta1` migration for Claude Managed Agents sandboxes stores every Agent Sandbox object as `v1beta1` with an empty patch:

```sh
for type in sandboxes.agents.x-k8s.io sandboxclaims.extensions.agents.x-k8s.io sandboxtemplates.extensions.agents.x-k8s.io sandboxwarmpools.extensions.agents.x-k8s.io; do
  kubectl get "$type" -A -o jsonpath='{range .items[*]}{.metadata.namespace} {.metadata.name}{"\n"}{end}' |
    while read -r namespace name; do kubectl -n "$namespace" patch "$type" "$name" --type=merge -p '{}'; done
done
```

The loop covers all namespaces, so if another application uses Agent Sandbox on the cluster, its objects are migrated first, following that project's migration guide. Kwame reruns the loop until every line ends in `patched (no change)` and fixes any object whose patch is refused before going on. Once GKE 1.37.2-gke.1325000 removes `v1alpha1`, an object still stored that way cannot be read or deleted, and listing its type across the cluster fails.